`expires_at` is the field on a Claude Files API file that holds its expiry time. When the Anthropic Python SDK (0.124.0 or later) is used through `client.files` with no beta header, the field is `None` for a file that has no expiry. Requests that send the older `files-api-2025-04-14` beta header behave differently: they receive `expires_at` only when an expiry has been set.